**`/clear` and Subagents in Claude Code Compared**

Anthropic's CLAUDE.md guide (November 25, 2025) describes two ways of keeping old material from interfering with new work in Claude Code. The underlying problem is that a session collects irrelevant context over time: file contents from earlier tasks, command outputs that no longer matter, and tangential conversations. According to the guide, Claude struggles to maintain focus on the current task as the signal-to-noise ratio drops.

| | `/clear` | Subagent |
|---|---|---|
| What it is | A command that resets the context window | An agent that maintains isolated context |
| Effect | Removes accumulated history and preserves the CLAUDE.md configuration (the project's persistent context file) | Prevents information from earlier tasks from interfering with new analysis |
| When to use it | Between distinct tasks | For distinct phases, best in multistep workflows where each phase requires a different perspective |
| The guide's example | Moving from debugging authentication to implementing a new API endpoint | A security review after implementing a payment processor |

The two cases differ in how the new work relates to the old. In the `/clear` example, the authentication details no longer matter and only distract from the endpoint work. In the subagent case, the same code is examined again from another angle. Anthropic warns that debugging details left in a conversation can color a later security review of that code, potentially causing Claude to overlook issues or to focus on concerns that were already resolved.

Implementation needs architectural context and feature requirements, the guide notes, while a security review needs fresh eyes focused solely on vulnerabilities. Its suggested wording is "use a sub-agent to perform a security review of that code".